**Q: First look at the JSON from the Compliance API's effective organization settings call. How do I read it?**

The body is one object with four top-level fields: `type`, `organization_id`, `settings`, and `api_keys`. Abridged, with the key entries left out:

```json
{
  "type": "effective_organization_settings",
  "organization_id": "91012d09-e48b-438e-a489-1bebfd8fa6f9",
  "settings": [
    {
      "name": "content_redaction_enabled",
      "type": "boolean",
      "value": true
    }
  ],
  "api_keys": []
}
```

`settings` is a list of rows, and every row holds a `name`, a `type`, and a `value`. Look at the row's `type` first, because it determines what shape `value` takes. Five row types exist: `boolean`, `integer`, `string_list`, `provisioning_mode`, and `data_retention`. The `api_keys` list describes Compliance Access Keys.